Miles from a store, a father opens a campground booking app and asks its helper, built on Claude Opus 5.6, how much fever reducer to give his toddler. The developer wants any number in the reply to come from the bottle's printed directions.

Anthropic's medication dosing block does this. It is system prompt text in `<medical_guidance>` tags that has Claude take a child's over-the-counter dose from the product's label, not from memory. The blocks for Claude Opus 5.6 and Claude Fable 5.2 state the reasoning in the same words:

```text
Dosing for children's over-the-counter medicines depends on the child's weight and the specific product. For infants and toddlers, a small error can cause real harm. The product's label is the most reliable source, so Claude reports accurately what it says.
```

Those lines are an excerpt. The developer pastes the complete Claude Opus 5.6 block into the system prompt, exactly as written.